**Q: Our eval code for a Claude email drafter is honestly ugly. Should I clean up its architecture before relying on it?**

Check two other things first, because the exact shape of an eval matters much less than they do. Show the test inputs to whoever owns the email drafter and see whether they say "yes, those are the cases I care about." Then show them the grades and see whether they say "yes, that's measuring the right thing." Those two reactions carry far more weight than whether the runner is a plain Python script, a CLI or a pytest suite. `/claude-api build-eval` reflects the same priorities: the inputs and the grading method are the two things it always asks the user to approve.